A survey-research firm codes open-ended answers with Claude in two ways: live for analysts and in bulk through batch processing. A developer drafts a single refusal handler for both paths. It would attach the discount token to each retry and, as a safety net, set `fallbacks` on that retry too.

Both parts of the plan collide with the rules of fallback credit, the Messages API beta (`fallback-credit-2026-07-01`) that makes a retry on another model cheaper after a refusal.

First, a retry that carries `fallback_credit_token` can't set `fallbacks`, so the live path has to remove that parameter from its token-bearing retry. If the path needs no custom logic, server-side fallback applies the credit without any hand-written retry.

Second, batch processing stays outside the feature in both directions: it returns no tokens and redeems none. The bulk path gets no credit, and its handler should not look for or send a token.